A blockchain or exchange that uses all default settings in TRES Finance will be missing from the platform settings results, since only explicit overrides on a platform or account are returned. For those that do have overrides, each item in `results` gives its `settingsId`, `platform` and `internalAccountId`, plus a nested object with values such as `commitStrategy`, `calculateBalanceDiff`, `minLastSyncedAt` and `maxToDate`. Running `introspect("PlatformSettingsObjectType")` reveals the remaining fields. This behavior belongs to the top-level `platformSettings` query of the TRES MCP GraphQL API, called for example as `platformSettings(platform: ETHEREUM)`.